# Worked Example: Three Fluency Habits in One Claude.ai Conversation

An instructor wants a lesson outline from Claude on Claude.ai. Her messages illustrate the three areas for improvement named in Anthropic's AI Fluency Index report (February 2026): setting the terms of the collaboration, staying in the conversation and questioning polished outputs. The report treats fluency as a matter of degree, so these are habits that most people can develop further.

**Opening message.** She writes: "I need a one-hour lesson outline on reading bar charts. Push back if my assumptions are wrong." The second sentence tells Claude how to interact with her, something found in just 30% of the conversations the Index studied. Expectations set this early can shift the dynamic of the rest of the exchange.

**After the first response.** She treats the outline as a starting point. "Why does the practice activity come last?" is a follow-up question. "The introduction feels too long" pushes back. "Aim it at beginners" refines the request. The Index calls this iteration and refinement, and no other behavior in its data correlated as strongly with the remaining fluency behaviors.

**After the revised outline.** The result looks tidy, so she pauses and asks, "Is anything missing?"

**What the example does not prove.** Her iterating did not necessarily cause her final question. The Index reports correlations only. It leaves open whether one behavior produces another or whether both stem from a shared factor like the complexity of the task or the user's preferences.